**Removing a record versus closing out a run in Claude Managed Agents**

Cleanup in Claude Managed Agents can mean two different things. If the goal is to wrap up a run, you almost always want to archive the session, environment or agent. That tears down any live container and stops quota counting, yet leaves the history retrievable by ID. If the goal is instead to get rid of the record altogether, archiving will not do it. For full removal, most Managed Agents resources offer their own `delete` endpoint, distinct from the archive call.